To embed a digital flipbook from Flipsnack, a user needs HTML embed code for the collection. That code can be produced from Claude, with a starting page and with dimensions that are either responsive or fixed. Producing it is one of the functions of the Flipsnack connector in the Claude marketplace, which is available to admins of a Flipsnack workspace on a paid plan.